**Q: Parcha's Agent SDK service: just a transaction monitor?**

No, it covers more than that. Parcha, an AI compliance company serving banks and fintechs, built a service that extends Claude Agent SDK functionality to any fintech standard operating procedure. Anthropic's customer case study credits the system with four abilities. It monitors transactions across multiple dimensions, and it evaluates counterparties through complex decision trees. It also performs in-depth analysis of businesses and individuals with what the case study calls bank-grade accuracy. Finally, it handles varying compliance requirements without Parcha rebuilding its core systems.